**People will launch my MCP App themselves from the Artifacts page, so I left `model` out of the tool's visibility. That's fine, right?**

No, that keeps the app off the page. A tool marked as a global entry point, the mark that lets Claude list its MCP App on the **Artifacts** page, must stay visible to Claude so that Claude can call it. In your server's `tools/list` result, `_meta.ui.visibility` has to be either omitted or contain `model`.

Remove the `visibility` field or add `model` to it, then refresh your connector's tools list and look again. Claude gives no error for a missed condition, so the only symptom is the absent app.